Prompt caching shows up in Claude billing as two operations. The cache write is charged the first time content is stored. The cache read, also called a hit, is charged when a later request retrieves that content. Both are priced as multiples of the model's base input price, and the read multiplier differs by model. Good candidates are a large system prompt, a document or a conversation history that would otherwise be reprocessed on every request. Latency drops along with cost.